**The reference merchant agent in anthropics/commerce-agents**

The GitHub repository anthropics/commerce-agents contains a reference merchant agent, an assistant that works alongside an operator inside that operator's back office. It reaches the business through a single `MerchantBackend`, defined in `merchant_agent/backend.py` (shorthand for `merchant-agent/core/merchant_agent/backend.py`).

Its work is divided into five flows, each a skill in `merchant-agent/skills/`:

- performance-insights
- catalog-listings
- inventory-operations
- pricing-promotions
- marketing-campaigns

Part of the agent is shared and part is its own. The mechanisms in `commerce_common/` (`commerce-common/commerce_common/`) are shared. The prompt, the tools, the gates and the executor belong to the merchant agent alone. Whatever a tool returns arrives inside `MERCHANT_FENCE`, which lives in `merchant_agent/fencing.py`.

The agent does not change the business directly when it writes. All writes go through staging tools: `stage_listing_update`, `stage_price_update`, `stage_inventory_action`, `stage_promotion` and `stage_campaign`. A staging call returns the staged record with a note and emits a `change_update` event. Only `apply_change` performs the platform write, and live state stays as it was until that call.

The same agent also produces the scheduled digest. A digest is one headless turn of the merchant agent, run by `merchant-agent/managed-agents/scheduled-digest/run_morning_digest.py`.

Developers who use Claude Code can get this design as a skill. The commerce-builder plugin in the same repository includes `commerce-merchant-operations`, which covers the agent's flows, staged changes and host approval, metrics from tool results, the analysis delegate, store memory, components and marketplace rules. Its description says to load it when building or reviewing an agent for the operators of a store, property, subscriber base or venue.